`screenshot` and `left_click` differ in what they hand back in Anthropic's example driver for Claude's beta browser toolset. The first returns base64 PNG data for the tab named by `input.tab_id`. The second clicks `input.target` in that tab and returns nothing, and the result text that the example's model, `claude-opus-5-6`, reads is "Clicked." In Python:

```python
def screenshot(
    self, context: BetaToolsetCallContext, input: BetaBrowserScreenshotInput
) -> BetaScreenshotResult:
    data = self.backend.png_base64(input.tab_id)
    return BetaScreenshotResult(data=data, media_type="image/png")

def left_click(
    self, context: BetaToolsetCallContext, input: BetaBrowserLeftClickInput
) -> None:
    self.backend.click(input.target, input.tab_id)
```

`backend` is your own browser automation wrapper.